Whether an evaluation succeeded or failed, its runtime metrics, how many security findings it produced, and the file, line, severity and description details of those findings all end up in one JSON file. An example name for such a file is `pr_example_repo_123.json`. It is placed in the output directory by the SAST (Static Application Security Testing) Evaluation Tool, which Anthropic's anthropics/claude-code-security-review repository provides for evaluating GitHub pull requests.